Deny Spend Limit Increase Request is an endpoint in the beta organization API of the Claude API. It denies a spend limit increase request that is still pending. The method is POST, and the request to act on is identified in the URL by the path parameter `spend_limit_increase_request_id`, a string that holds the ID of the spend limit increase request.

```
POST /v1/organizations/spend_limit_increase_requests/{spend_limit_increase_request_id}/deny
```